A finding such as "surface looks wrong" offers no measured characteristic to compute on. Such a nonconformance report (NCR) carries `is_subjective` set to true, and the downstream analysis leaves out computed pattern checks that depend on a measured characteristic, explaining the omission. A report with an empty `measurements` list is handled by reasoning from the described condition, without the possibility of an SPC (statistical process control) drift check. Neither gap blocks the work. This is the degraded behavior that the claude-for-manufacturing plugin's NCR contract, in anthropics/claude-plugins-official, assigns to the `root-cause-capa` skill.